A rescue, in the Claude API's beta server-side refusal fallbacks, is the re-run of a declined request on the model named in the `fallbacks` parameter. It is billed at that fallback model's own rates, and cache repricing is applied automatically. The declined attempt is not necessarily free: when the first model, such as Claude Fable 5.2, declines mid-stream, that portion is billed at normal rates. A decline that happens before any output follows separate refusal billing rules.